Each quarter, Omar in finance asks engineering how much the payments team spent on Claude compared with the search team. So far the answer has come from a hand-kept list matching people to projects.

A Claude apps gateway can log spend by group. Omar's admin picks a group that the company's identity provider (IdP) sends for its members, then sets that group in those developers' Claude Code settings. From then on, the gateway logs the group together with the tokens and cost of their requests.

The feature only affects logging: caps, pooled budgets, and routing stay as they are, so nobody's ceiling moves.

There is a version requirement on both ends. Every gateway replica must be upgraded to Claude Code v2.1.327 or later before starting, and developers' machines need v2.1.327 or later as well.